Requests sent to `claude-mythos-preview`, `claude-mythos-5`, `claude-mythos-5-1`, or `claude-mythos-5-2` can be traced. So can requests to `claude-fable-5`, `claude-fable-5-1`, and `claude-fable-5-2`, and to the Haiku models `claude-haiku-4-5-20251001` and `claude-haiku-5-5`. On the Sonnet side, `claude-sonnet-4-6`, `claude-sonnet-5`, `claude-sonnet-5-5`, and `claude-sonnet-5-6` qualify. Opus adds `claude-opus-4-5-20251101`, `claude-opus-4-6`, `claude-opus-4-7`, `claude-opus-4-8`, `claude-opus-5`, `claude-opus-5-5`, and `claude-opus-5-6`. All twenty are supported by OpenTelemetry tracing, a stable feature of Claude Platform.